A wedding-venue company has a small Python worker that turns each Claude event into a row for its staff dashboard. The worker raises an exception whenever it meets an event kind missing from its lookup table, and one odd record halts the whole batch.

Those events come from the Compliance API Activity Feed (`GET /v1/compliance/activities`), which produces hundreds of activity types and can gain new ones. A handler built for it should let an unfamiliar `type` or `actor.type` pass through, and skip over any field it was not written to read. Built that way, the integration survives the release of new activity types.

```python
label = LABELS.get(activity["type"], activity["type"])
who = ACTORS.get(activity["actor"]["type"], activity["actor"]["type"])
```

Here `LABELS` and `ACTORS` are the worker's own tables, and an unknown value is kept as it arrived.